A team that wants local code reviews in Claude Code to follow a file kept in its own repository can place that file at the repository root on the default branch and name it REVIEW.md. Support arrived in Claude Code 2.1.333, when the `/code-review` command began following it. Two details identify the file: the root location and the default branch.